**Am I right that GitHub is the built-in code host for the Engineering plugin in anthropics/knowledge-work-plugins, and that GitLab is only suggested as an alternative?**

Yes, that matches the plugin's connector table. For the Source control category, GitHub is the one included MCP server, meaning the connector that comes with the plugin. GitLab appears under other options, and so does Bitbucket. In the plugin's files the category is written as `~~source control`, a placeholder for whatever version control tool the user connects. Being an "other option" does not make GitLab or Bitbucket unusable: the plugin is described as tool-agnostic, and any MCP server in the source control category works with its workflows.